`GET /v1/sessions/{session_id}` can be polled for outcome status in Claude Managed Agents (beta). The response's `outcome_evaluations[].result` gives the status of each outcome, a goal graded against a rubric. It reports `pending`, `running` or `evaluating` until an evaluation completes. With the Python SDK, given a `client` and an existing `session`:

```python
session = client.beta.sessions.retrieve(session.id)

for outcome in session.outcome_evaluations:
    print(f"{outcome.outcome_id}: {outcome.result}")
    # outc_01a...: satisfied
```

The alternative to polling is listening on the event stream for `span.outcome_evaluation_end`.